**We've run managed MCP servers on Claude Desktop on 3P for a while, and I've always understood that it never follows redirects. Is that still true?**

It's true only for versions earlier than 20.10192.0, which follow no redirect from a managed server. Claude Desktop 20.10192.0 or later makes one exception: it follows an HTTP 307 or 308 redirect if all that the redirect changes is a slash at the end of the address. It follows no other redirect from an `http` server, so a redirect to a different host or path isn't followed.

No version follows a redirect from the server's authorization server on metadata and token requests. If the connection test reports that redirects are not followed, set `url` to the final address, trailing slash included.